**The `scanned` output of scan-plugins**

`scanned` is an output of the `scan-plugins` GitHub Action in anthropics/claude-plugins-community, the action that runs a Claude-based policy review of external marketplace entries. It is a JSON array of full verdicts. The README lists these fields for a verdict:

```
{name, passes, summary, violations, may_make_external_network_calls, may_download_additional_software}
```

The last two are the network-calls and software-install flags that also appear in the action's step-summary table.